**What a confirmation holds and what it covers**

Claude Managed Agents, a beta product that uses the header `managed-agents-2026-04-01`, offers async tools, with which the agent calls its tools from scripts. A confirmation in such a session has two boundaries. One decides which work stops, and the other decides what the approver has agreed to.

*Which work stops.* Permission policies are applied to every call that a script makes, one call at a time. When a call needs confirmation, it does not start until you allow it. Custom tools differ in who does the holding: your client has to hold the call until you allow it. The pause reaches only the code that needs the held call's result. The script's other calls, the agent's other scripts and the agent itself can all carry on, with the caveat that the server can delay a call.

*What the approver agreed to.* A confirmation covers the call's input and nothing else. Take a shell call whose input is the command `./publish.sh`. The approver sees that string and allows it. During the wait, other calls were free to edit `publish.sh`, move the shell to a different working directory, or change an environment variable that the script reads. The string is the one that was approved, yet the files and the shell state behind it may no longer be what they were when the request appeared.

The second boundary follows from the first. Because the rest of the session keeps running, it can alter whatever the held call reads once it starts.